**Code review: a TypeScript browser agent that never closes its driver**

The submitted code uses the beta browser toolset in the Anthropic TypeScript SDK. `ExampleBrowser` stands in for a real provider's driver class, the object that operates the browser.

```typescript
const client = new Anthropic();
const browser = new ExampleBrowser();
const runner = client.beta.messages.toolRunner({
  model: "claude-opus-5-6",
  max_tokens: 1024,
  tools: [browser],
  messages: [{ role: "user", content: "Open example.com and tell me its heading." }]
});
for await (const message of runner) {
  console.log(message);
}
```

**What is right.** `tools: [browser]` is correct, since the `tools` entry is the driver instance itself. The model `claude-opus-5-6` is on the supported list for the SDK toolsets. Iterating the runner with `for await` is also the expected pattern.

**What needs changing.** Nothing closes the browser. The tool runner never closes the toolset, so it remains open once the loop ends. Wrap the run in `try` and close the driver in `finally`:

```typescript
import Anthropic from "@anthropic-ai/sdk";
import { ExampleBrowser } from "example-browser-provider"; // made-up provider

const client = new Anthropic();
const browser = new ExampleBrowser();
try {
  const runner = client.beta.messages.toolRunner({
    model: "claude-opus-5-6",
    max_tokens: 1024,
    tools: [browser],
    messages: [{ role: "user", content: "Open example.com and tell me its heading." }]
  });
  for await (const message of runner) {
    console.log(message);
  }
} finally {
  await browser.close();
}
```

**For later.** If a second task is added, it does not need a new driver. One instance can serve several runs, so put both runs in the `try` block and let the single `await browser.close()` follow them.